The Manage plugins dialog in Claude Code for VS Code received three updates in version 2.1.285. A plugin options form asks for any unset options when a plugin that has options is installed, and a gear on the plugin's row changes them later. A failed plugin action opens a popup that explains the failure and offers the fix where there is one. The dialog also asks before removing a marketplace or turning off a plugin that the project's shared `.claude/settings.json` turns on.